**Rivet SDK**

Rivet SDK, as described by the `zoom-general` skill of the partner-built Zoom plugin, is "a Node.js framework that bundles Zoom auth handling, webhook receivers, and typed API wrappers." In the skill's table of goals and destinations, building server-side integrations with Rivet, covering auth, webhooks and APIs, is matched to the `rivet-sdk` skill. The Zoom plugin is published in Anthropic's knowledge-work-plugins repository on GitHub.